A flagged session with no matching email doesn't always indicate a mail fault on a self-hosted Claude Managed Agents server. The check may have failed or hit the spend limit, and in either case nothing is sent. A restart may have failed the daily check, which holds the message until the following daily check. New high-risk sessions found by a daily check are the only trigger for a flagged-session email from risk detection.